The GleanMark plugin for Claude ties its results to the official trademark record. As its marketplace listing states, results cite real USPTO serial numbers and registration numbers. They also link back to gleanmark.com. A user who asks Claude who owns a mark, for example, gets results from the plugin that carry those USPTO numbers and the link.